The `@modelcontextprotocol/codemod` package, run with its `v1-to-v2` argument, migrates a project from v1 to v2 of the MCP (Model Context Protocol) TypeScript SDK. Anthropic's mcp-builder skill gives the command as:

```
npx @modelcontextprotocol/codemod@latest v1-to-v2 .
```

The skill offers it for projects whose `package.json` depends on the v1 package, `@modelcontextprotocol/sdk`. The v2 package that such a project moves to is `@modelcontextprotocol/server`.